Three circumstances make a chat unreadable through Anthropic's Compliance API: a hard delete through the API, expiry under the organization's retention policy, and ownership by an organization beyond the calling key's reach. To verify the ID, look in the Activity Feed for a recent `claude_chat_viewed` or `claude_chat_created` record. If one exists and the read keeps failing, the ID is real but the chat is either permanently deleted or out of scope. The response in these cases is 404 `not_found_error` with a message beginning `Chat conversation not found`.